# The Four Spend Limits in Claude Enterprise

A Claude Enterprise organization on usage-based billing pays according to how much its members use Claude. An Owner or Primary Owner can cap that spending at four levels.

The **organization spend limit** is the ceiling for the whole organization. Alerts go out when spending reaches 75% and 90% of it. Once it is reached, usage stops for every member and stays stopped until the limit is raised or a new billing period starts.

A **group spend limit** assigns one monthly figure to a group, but the figure is measured per person. Every member of the group receives that same limit separately, and the group's combined spending is not what gets compared against it.

An **individual spend limit** is a monthly figure for a single member. Where a member has one, it overrides any group limit.

A **pooled group budget** is the shared option: one monthly amount that the whole group draws from. It sits alongside each member's own limit, and usage counts against both. A member stops when their own limit is used up, or when every pooled budget available to them has run out.

Limits often overlap, and the order is fixed. The individual limit applies first, and the group limit comes after it. A member who has neither, and who has no seat-type default, has no spend limit of their own. That member is still bound by the organization limit and by any pooled budget.

At any of these levels, usage can run slightly past a limit before it pauses.